# Code review: a Claude API handler in the Anthropic Java SDK

This helper was submitted to wrap calls to the Messages API:

```java
void run(Runnable call) {
    try {
        call.run();
    } catch (RateLimitException e) {
        System.err.println("Rate limited, try again soon");
    } catch (AnthropicException e) {
        System.err.println("Failed");
    }
}
```

**The spend cap is hidden.** A class catches its subclasses too, so `RateLimitException` also takes `EnforcedSpendLimitReachedException`, the error for reaching the monthly spend cap. That 429 keeps failing until access resumes, which makes the message misleading. Each error code has a class of its own; add `com.anthropic.models.EnforcedSpendLimitReachedException` above the rate limit clause.

**The last clause is too coarse.** `AnthropicException` catches all of the following, and they deserve different treatment. `AnthropicIoException` means a connection failure, a client timeout, or a connection lost in mid-stream. `SseException` means an error event in a stream. `AnthropicServiceException` spans every error response plus those stream events.

**Use the status classes.** The `com.anthropic.errors` package has `BadRequestException` (400), `UnauthorizedException` (401), `PermissionDeniedException` (403), `NotFoundException` (404), `ConflictException` (409), `ContentTooLargeException` (413), `UnprocessableEntityException` (422), `RateLimitException` (429), `GatewayTimeoutException` (504) and `OverloadedException` (529). `InternalServerException` covers every 5xx, such as 500, 504 and 529, so it belongs below the 504 and 529 clauses.

**Billing errors need a comparison.** Status 402 has no dedicated class. Catch `AnthropicServiceException` and compare `statusCode()`.

```java
void run(Runnable call) {
    try {
        call.run();
    } catch (com.anthropic.models.EnforcedSpendLimitReachedException e) {
        System.err.println("Spend cap reached");
    } catch (RateLimitException e) {
        System.err.println("Rate limited");
    } catch (AnthropicServiceException e) {
        System.err.println(e.statusCode() == 402 ? "Billing problem" : "API error");
    } catch (AnthropicIoException e) {
        System.err.println("Connection problem or timeout");
    }
}
```

**A note for logging.** Both `errorCode()` and `type()` return an `Optional`, so handle the empty case when reading them.